Something looks inconsistent in the logs of a car-wash booking bot. Its Rust backend reaches Claude through a company gateway, and most 503 responses are followed by a second attempt, but one was not. That response carried the header `x-should-retry: false`.

The Anthropic Rust SDK (beta) behaved as designed. By default it automatically retries connection errors, timeouts, 408 Request Timeout, 409 Conflict, 429 Too Many Requests and 5xx server errors. When a response includes `x-should-retry`, set to `true` or `false`, the SDK obeys that header instead of the status code, so a `false` value stops the retry of a 503.

One more exception applies. Certain create methods, `client.messages().batches().create()` among them, are retried only after a 429 or when the SDK can't connect, which avoids duplicate resources.